Tidying up at year end, an office manager at a small law firm notices that finished client folders are still on disk and wonders whether they will be removed on some schedule. In the employment-legal plugin of Anthropic's claude-for-legal repository, the matter-workspace skill does not enforce retention. Closing a matter with `/employment-legal:matter-workspace close <slug>` archives it and does not delete it. The folder moves to:

```
~/.claude/plugins/config/claude-for-legal/employment-legal/matters/_archived/<slug>/
```

There it remains readable but not active, and the skill notes that closed matters stay readable for retention and conflicts purposes. Retention policy itself is out of the skill's scope, so how long those archived folders are kept is something the skill does not decide for the firm.